**Q: Am I right that each person on the Claude Team plan gets more usage than someone on Pro, and that it isn't only a billing arrangement?**

Yes, that is how Anthropic described it. In the May 1, 2024 announcement of the Claude Team plan, increased usage was the first feature listed: the plan provides greater usage per user than the Claude Pro plan. Anthropic said this enables every teammate to significantly increase the number of chats they can have with Claude. The comparison is per user, so it applies to each member of the team. Tools for managing users and billing were a separate feature of the same plan.